A research fellow in dermatology keeps mixing two things in her protocol draft: how poorly patients are served today, and what nobody has yet found out. Her mentor wants them separated.

Anthropic's healthcare plugin includes the clinical-trial-protocol skill, which gives each its own paragraph, about 15 lines apiece, in the Study Rationale (Section 2.1). In the Clinical Problem paragraph, Claude describes the disease with its epidemiology, prevalence and incidence, taken from the skill's Step 1 research. It then states the current standard of care and the limitations of current treatments, namely efficacy gaps, safety issues and access problems.

The Evidence Gap paragraph follows. There Claude states what is unknown or poorly understood about treating the condition, the specific question this study answers, and why the matter hasn't been studied adequately before. The first paragraph describes the patients' situation, and the second names the missing knowledge.